Join keys in the claude-for-manufacturing consolidated dataset always come as a pair: a key column and a matching `_verbatim` column. `part_number` is required on any tab keyed by part, including `inventory`. `production_wo` is required on production tabs, `sales_order` on sales tabs, and `lot_number` on lot and inspection tabs. `asset_id` is required on asset, downtime and maintenance tabs, and `supplier_id` on `purchase_orders`. The partner columns follow the pattern `part_number_verbatim` and `asset_id_verbatim`.